# Decision Guide: Where Can Claude Analytics Be Split by Product?

Claude's organization analytics endpoints use a `product` dimension to show which Claude product generated activity. Support for it differs by endpoint, so check the endpoint before planning a per-product report.

**For connector usage by product, use Get Connector Usage.** This beta endpoint, `GET /v1/organizations/analytics/connectors`, serves Claude Enterprise organizations and needs an API key with the `read:analytics` scope. When grouped by `product`, a row's `product` value is one of five canonical Cost & Usage product names:

- `chat`
- `claude_code`
- `cowork`
- `office_agent`
- `chat_cowork_unified`

The last one stands for Chat and Cowork unified, which places Cowork's features inside claude.ai chat. As a `product` filter value, `chat_cowork_unified` is accepted only where Chat and Cowork unified is available.

**For plugin usage by product, expect three values.** On `/plugins`, only `cowork`, `claude_code` and `chat_cowork_unified` occur, because no other surface has plugin attribution. A plugin report has no `chat` or `office_agent` rows to show.

**For artifacts by product, expect four values.** On `/artifacts`, the values are limited to `chat`, `claude_code`, `cowork` and `chat_cowork_unified`, which are the surfaces that create artifacts. `office_agent` does not occur there.

**For chat projects, do not use the product dimension.** `/apps/chat/projects` does not support it. A `product` entry in either `group_by[]` or `filter[]` is rejected, so the request has to go out without one.

| Endpoint | Number of `product` values |
|---|---|
| `/connectors` | five |
| `/artifacts` | four |
| `/plugins` | three |
| `/apps/chat/projects` | dimension not supported |